**Files pane: confirming that preview scripts are off in Claude Desktop**

The **Files** pane in Claude Desktop's Code tab needs its own check once the `disableRemotePreviewScripts` managed setting is in place and Desktop has restarted. In an SSH or WSL session, select **Files** and open an HTML file from the file tree. When scripts are off, the pane offers no **Preview** (an eye icon) for that file after a few seconds. Seeing the page, or still being offered **Preview**, means scripts still run. Verify where the key was put, that its value is the JSON Boolean `true`, and that Desktop is v7.37095.0 or later.